A spreadsheet analysis app answers questions about uploaded sales data, and its business customers pay for their own Claude usage. Plain questions work. Then the developer lets Claude run code to compute the figures, and the requests charged to customers start coming back with a 400.

The cause is a limit of Linked billing, the beta feature of Claude Platform OAuth that lets an app bill a Claude API request to a customer's own Claude organization. The Messages API (`/v1/messages`) can bill a customer, but a request that does so can't use billable code execution features. The API refuses that combination with a 400.

The fix is to choose the payer by request. Requests that need billable code execution go out as ones that the app's own organization pays for. Messages API requests that don't use those features can still be billed to the customer.